`~~HRIS` is the placeholder that the `performance-review` skill in Anthropic's human-resources plugin uses for a connected HRIS (human resources information system). If that connector is available, the skill instructs Claude to do two things: pull prior review history and goal tracking data, and pre-populate the employee's details and current role information. These steps apply only when the HRIS is connected.